# Anatomy of the dispatcher log query

One shell pipeline decides which files survive a Kubernetes upgrade of self-hosted Claude Managed Agents from release 0.16.0 or earlier. That upgrade can permanently remove the `/workspace` volumes belonging to deleted sessions and to sessions lost in a restore. The pipeline identifies those sessions:

```bash
kubectl -n cma logs deployment/cma-dispatcher --since=6m \
 | grep "could not check the claim's session" | grep "403 Forbidden"
```

| Piece | Role |
| --- | --- |
| `-n cma` | Selects an environment's namespace. Replace `cma` and run the pipeline once for each environment. |
| `deployment/cma-dispatcher` | Points at the dispatcher, the component that manages the environment's sandboxes. |
| `--since=6m` | Reads six minutes of log, slightly longer than the 5-minute interval at which the dispatcher writes these lines. |
| First `grep` | Keeps lines containing "could not check the claim's session". |
| Second `grep` | Narrows them to lines containing "403 Forbidden". |

Every surviving line identifies one session, whose ID follows `session_id`. A session that you expected but don't see calls for patience: wait, then run the pipeline again.

The output is only a list, and nothing has been saved yet. The second step is to copy the files that matter out of those sessions' volumes, using whatever Kubernetes tools you already have. Both steps must happen while the old release is still running.